**How refused uploads can halt prompt inspection (Inference hooks)**

Prompt checks can stop because of a problem that began with files. Each time an AI security server refuses a file frame, including with a `413` status, the refusal adds to the count that trips the circuit breaker, except in shadow mode, and a trip covers prompts too. The refused file itself goes through without inspection when failure handling is set to **Allow the request**. Inference hooks, a Claude Enterprise feature whose file checks are in beta, classifies such a refusal as a webhook failure.